The author of a job launcher worries about a silent failure: her program believes it can adjust a sandbox's rules, but the pipe was never wired up and the job runs on regardless.

Anthropic's Sandbox Runtime (srt) guards against this for `--control-fd`, the option that names a descriptor carrying live config updates. The value must be an integer of 3 or above, since `0`-`2` are the standard streams, and the descriptor must be readable.

```bash
srt --control-fd 3 -- npm test
```

If srt cannot read the descriptor it was given, it exits with an error instead of running the command, so a dead channel never passes for a live one. Later failures depend on timing. A channel that dies before it has delivered a single update takes the command down with it. One that dies afterward is reported, and the command keeps running under the config last applied.